**Does my context deadline reset when the SDK retries?**

*I assumed each retry of a Claude request in Go got a fresh five minutes from my context. Is that wrong?*

Yes. In the Anthropic Go SDK, a context timeout covers the entire call, retries included, and it doesn't start over. For a limit on each individual attempt, use `option.WithRequestTimeout()`. The two can be combined:

```go
ctx, cancel := context.WithTimeout(context.Background(), 5*time.Minute)
defer cancel()

message, err := client.Messages.New(
	ctx,
	anthropic.MessageNewParams{
		MaxTokens: 1024,
		Messages: []anthropic.MessageParam{
			anthropic.NewUserMessage(anthropic.NewTextBlock("What is a quaternion?")),
		},
		Model: anthropic.ModelClaudeOpus5_6,
	},
	option.WithRequestTimeout(20*time.Second),
)
```

Here each attempt gets 20 seconds, while all the attempts together share the context's 5 minutes.